Capital letters mark the C# form of Claude Admin API calls, which manage an Anthropic organization. What Python writes as `client.beta.organization.users.list(limit=10)` becomes `client.Beta.Organization.Users.List(new() { Limit = 10 })` in the C# SDK, with PascalCase accessors and a `Limit` property. The call produces a page of members. To continue through the later pages automatically, run `await foreach` over that page's `Paginate()` method:

```csharp
await foreach (var u in page.Paginate()) { /* ... */ }
```